A terminal tool that displays both the reasoning summary and the final answer from `claude-opus-5-6` has to tell two kinds of streamed content apart. With the Anthropic Python SDK, it walks the Messages API events using `for event in stream:` and keeps those of type `"content_block_delta"`. The delta's type then decides the field: `thinking` for a `"thinking_delta"`, `text` for a `"text_delta"`.

```python
import anthropic

client = anthropic.Anthropic()

with client.messages.stream(
    model="claude-opus-5-6",
    max_tokens=20000,
    thinking={"type": "adaptive", "display": "summarized"},
    messages=[{"role": "user", "content": "Find the GCD of 1071 and 462."}],
) as stream:
    for event in stream:
        if event.type == "content_block_delta":
            if event.delta.type == "thinking_delta":
                print(event.delta.thinking, end="", flush=True)
            elif event.delta.type == "text_delta":
                print(event.delta.text, end="", flush=True)
```